**Q: Where do I download the signing keys from Anthropic for the JWTs my back end needs in Claude Platform OAuth?**

There's nothing to download, because the keys are yours. In Claude Platform OAuth (beta), the identity provider is never Anthropic. It's a service in your own infrastructure that signs short-lived JWTs for your back end and publishes its public keys as a JSON Web Key Set (JWKS).

To make Anthropic accept JWTs signed with those keys, your organization registers the identity provider through Workload Identity Federation, a feature of the Claude Console. When your back end then sends a client assertion (the JWT that authenticates your OAuth app), `auth.claude.com` checks it against the keys registered for that issuer and against your app's settings.